The address auth.claude.com is what to look for when a Claude login prompt appears while you're signing in to another app, which can happen even during an active Claude session. Once the address checks out, use Google or your email address. If the message reads "Your organization requires single sign-on (SSO)," go through your organization's SSO instead, and if it reads "Sign in again to continue," repeat your Claude login. These prompts belong to Sign in with Claude, in beta.